**`createSession()` and the removed V2 session API**

`createSession()` belonged to the experimental V2 session API of the TypeScript Claude Agent SDK, where it was used with a `send` / `stream` pattern. That API was removed in TypeScript Agent SDK 0.3.142. Its replacement is the `query()` function together with its session options: continue (pick up the most recent session in the current directory), resume (return to a session by ID) and fork (start a new session from a copy of an existing session's history).